After automating a few separate steps, a sales director wonders whether anyone is trying to connect the entire process, from early interest to a signed deal. Cox Communications was working on that as of Anthropic's June 25, 2026 Q&A. Eric Pace, Head of AI, called it the company's most ambitious piece: "an agentic system that can take a whole sales segment from the first signal to a closed order." Cox was building it on top of its existing multi-agent systems, which are backed by Claude through Amazon Bedrock and handle lead validation and enrichment, campaign creation and brief execution, and seller enablement. Pace described those underlying systems as in production and the new system as something Cox was still building.